**Q: What credential does my deploy job need to change which Plugin version our members get?**

It needs an Admin API key that carries the `write:plugins` scope. That is the credential accepted by Update Plugin, `POST /v1/organizations/plugins/{plugin_id}`, the Plugins API endpoint that sets and pins the served version of an organization-owned Plugin. Both parts matter: the key has to be an Admin API key, and it has to have that scope. In a curl request the key goes in the authorization header:

```bash
-H "Authorization: Bearer $ANTHROPIC_API_KEY"
```

The organization must be on Claude Enterprise without HIPAA readiness enabled.